For a first exercise, a new user can choose a single community skill that fits a project already under way, install it from the registry, and get a feel for the allowlist gate, the check applied before an installed skill runs. Users who would rather not choose are offered another route: "Or tell me what's on your plate and I'll pick." Both options come from the `cold-start-interview` skill in Anthropic's legal-builder-hub plugin, in the anthropics/claude-for-legal repository.